The code execution tool, Claude's sandboxed environment for Bash commands and file operations, is available on every model through the Messages API. Four platforms offer it: the Claude API, Claude Platform on AWS, Claude Models on Google Cloud (Anthropic managed), and Microsoft Foundry (hosted on Anthropic). Its status is stable on each of the four.